**Q: I pasted this block into my Claude for Desktop config without really understanding it. What do the parts mean?**

```json
{
  "mcpServers": {
    "weather": {
      "command": "dotnet",
      "args": ["run", "--project", "/ABSOLUTE/PATH/TO/PROJECT", "--no-build"]
    }
  }
}
```

Each entry under `mcpServers` in `claude_desktop_config.json` gives Claude for Desktop two pieces of information about a Model Context Protocol (MCP) server. The key is the server's name, so this block says that a server called "weather" exists. The `command` and `args` values together say how to launch it. For the C# tutorial weather server shown here, they combine into:

```bash
dotnet run --project /ABSOLUTE/PATH/TO/PROJECT --no-build
```

The capitalized path is a placeholder for the absolute path to your own project.